A brand protection manager at a sneaker company writes to legal: "Someone is blatantly ripping us off online." Counsel replies that this is not enough to build a letter on and asks what details to gather.

Step 2 of send mode in the cease-desist skill, from Anthropic's ip-legal plugin in the claude-for-legal repository, supplies the list. It asks for the infringing conduct "in specifics, not adjectives":

- **Who** is doing it: entity name, individual or platform handle.
- **What** is accused: the mark, the copy or the product, with samples attached or described.
- **Where**: website URL, marketplace listing, physical retail or social media.
- **Since when**: the date first observed and the earliest use that can be documented.
- **Evidence**: screenshots, receipts, a watch-service hit or customer confusion reports.

The skill's reasoning is that adjectives give away a thin record.